The `check-mail` command of self-hosted Claude Managed Agents, which sends a test email, is invoked differently on each platform. On Docker Compose, use the following form, and replace `linux_amd64` with `linux_arm64` on an Arm host:

```bash
docker compose exec cma-server /opt/cma-server/bin/linux_amd64/cma-server check-mail \
  -config /etc/cma-server/config.yaml -to user@example.com
```

On Kubernetes, the command runs in `deployment/cma-server` and the binary has another path:

```bash
kubectl -n cma-server exec deployment/cma-server -- /usr/local/bin/cma-server check-mail \
  -config /etc/cma-server/config.yaml -to user@example.com
```